A plant manager opens the morning report and sees a dollar figure for scrap but none for lost machine time. Claude for Manufacturing resolves commercial rates in order: an `MFG_*` environment variable first, then a confirmed rate, then a placeholder, per `shared/secret-config.md`. This plant has no rate on file for downtime, so `daily-production-report` prices scrap only and states that downtime is unpriced.

Other skills state their own limits when a rate is missing. `quote-build` blocks the line that the rate feeds, and `breakdown-diagnosis` reports downtime in hours only. The gaps list names the missing rate, never its value. Once a rate exists through an environment variable or a confirmed entry, the skills that price can use it.